**The `tool_result` for a failed browser member call**

In the Claude API's browser use tool (`browser_toolset_20260801`), your application runs every member tool, such as `navigate` or `left_click`, and answers each call with a `tool_result`. For a call that failed, that block is an ordinary error result with four properties: it sets `is_error: true`, its content is text explaining the problem, it echoes `"toolset_name": "browser"`, and it has no `browser_state` block (the block that reports tabs and state changes).

```json
{
  "type": "tool_result",
  "tool_use_id": "toolu_01LeUTyqkhRxBFq1QTG3pkwN",
  "toolset_name": "browser",
  "is_error": true,
  "content": "Error: Navigation to https://example.com/status timed out after 30 seconds. The page may be unavailable."
}
```